Last month a real estate lawyer was shown a community tool for closing work, looked at it and passed. He handles closings every week and does not want the same pitch each time.

The related-skills-surfacer skill, which suggests community legal skills as part of the legal-builder-hub plugin in Anthropic's claude-for-legal repository, has a frequency limit for this. It tells Claude never to surface the same skill twice. The reasoning is that a user who didn't install a skill the first time "saw it and decided no." Dismissals are tracked in this file:

```
references/surfaced.json
```

For the lawyer, declining to install counts as his answer. However many closings follow, and however well that skill matches them, the instruction is that it should not come up again.